**The contract from turn 2 is missing at turn 40**

A user attaches a contract as a document, the application summarizes the conversation, and a later question asks for the exact wording of one clause. The document is no longer in the request, so it has to be uploaded again or the clause restated. Images, fetched URLs and `container_upload` blocks in the summarized messages vanish the same way. This is a limit of on-demand compaction in the Claude Messages API (beta, `compact-2026-09-04` header), where the `compaction` block takes the place of those messages.